# Five mistaken beliefs about Claude Tag Bundle plugins

Each belief below concerns the plugin list of a Bundle, the set of instructions and access that Claude Tag attaches to Slack channels or workspaces. The corrections apply to the Claude Tag API beta, which only Claude Enterprise organizations can use.

**"Anything listed is loading."** Get Bundle Plugins returns all that the Bundle holds, unpaginated, and says nothing about loading. Plugins that were deleted, withheld by content scanning, or hidden with their marketplace stay listed after they stop loading. Plugins hidden from members after being added can appear too, along with entries stored through claude.ai that aren't plugin IDs. You can send all of these back unchanged.

**"Read-only mode freezes the list."** A person can still edit it in claude.ai. Connecting a credential also changes it for some services, because claude.ai then adds Anthropic's plugin. Read the current list and merge in new arrivals before Update Bundle Plugins, which removes whatever you omit.

**"Sending the IDs in a new order reorders them."** Kept plugins hold their positions, and added ones follow in the order sent.

**"An update takes effect everywhere."** Sessions that start afterward use the new list. A session already running doesn't gain an added plugin and might keep a removed one.

**"`not_available` always blocks adding."** The value is harmless when it shows only because nobody chose a setting. The real blockers, which return `400` with `plugin_not_available`, include an administrator setting the plugin to `not_available`, a group of members with its own installation setting, and an administrator setting the marketplace default to `not_available` when the plugin has no organization-wide setting.

To look up IDs, page through the Plugins API, which isn't available to organizations with HIPAA readiness enabled.